**Extra cleanup for the oldest starting models of a Claude Sonnet 5.6 migration**

Three starting models share extra cleanup on the way to Claude Sonnet 5.6: Claude Haiku 4.5, Claude Sonnet 4, and Claude Sonnet 4.5. Their Messages API code needs a review of tool input parsing, a substitute for assistant prefills, and fewer beta headers. One header, `fine-grained-tool-streaming-2025-05-14`, gives way to a setting on each user-defined tool that needs it:

```json
{"eager_input_streaming": true}
```

With a computer use or browser use toolset, that header returns a 400 error. Two of the three, Claude Haiku 4.5 and Claude Sonnet 4.5, additionally replace `output_format`.